**Q: Are agents in Claude Managed Agents throwaway objects? I figured one agent per conversation, like a temp file.**

That mental model doesn't fit: agents are persistent, reusable and versioned. You create one a single time, save the ID that `agents.create` returns, and hand that ID to every later `sessions.create` call. The session is the thing you start for each piece of work.

In Python, the per-request code only needs the stored values:

```python
session = client.beta.sessions.create(
    agent=stored_agent_id,
    environment_id=stored_environment_id,
    async_tools={"type": "enabled"},
)
```

Keep `client.beta.agents.create` out of the request path. If your project has to provision agents programmatically, put that call in setup code and let request handlers read the saved ID.